An organization with HIPAA readiness turned on does not meet the prerequisites for running sessions in Claude Managed Agents with cloud or self-hosted sandboxes. Moving from an Anthropic-managed cloud sandbox to a sandbox on your own infrastructure doesn't change this, since both types need an organization without that setting. Claude Managed Agents is Anthropic's managed harness for autonomous agents and is in beta.